**Worked Example: Revising a Weak Pulse Draft**

The business-pulse skill in Anthropic's small-business plugin directs Claude to turn data from a business's connected tools into a one-page brief called the pulse. Suppose a first draft contains three vague lines and keeps a Slack message apart from the stalled HubSpot deal it concerns. The skill's rules change each part.

**The revenue line.** The draft says "revenue is healthy." Under the rule that numbers lead and words follow, it becomes "USD 43k this month, ▲ 8% MoM", which lets the owner decide whether that is good.

**The receivables line.** The draft says "some concerning receivables." Names and dollars replace adjectives, so the better version is "USD 4,200 from Acme, 23 days overdue".

**The risk entry.** The draft says "some overdue invoices," wording the skill calls useless. A risk entry has to name a specific record and a next step. The skill's actionable model is "USD 3,400 from Acme Corp, 47 days overdue, no response since Mar 12".

**The unconnected findings.** The Slack message and the stalled deal belong together in the #1 Priority section. According to the skill, this cross-connector synthesis is what makes the pulse more useful than checking every tool separately.

**The quiet section.** Any section with nothing worth reporting gets "No material changes" instead of filler.

Rendered as the skill's HTML page, the revised content falls into fixed places. The Slack-and-deal link appears in the #1 Priority panel at the top. Month-to-date revenue becomes a stat tile with its delta beneath it as context, alongside tiles for cash balance and weighted pipeline. The overdue invoice risk goes in the watch-list table, whose amount columns use tabular-nums. Green, yellow and red section ratings display as good, warn and critical status pills, and any unavailable connector is named in a single appendix line.